An agent's sandbox may reach `example.com` but be refused at `www.example.com`, or reach the subdomains while the bare domain stays blocked. In Claude Managed Agents (beta), with a cloud environment on `limited` networking, both results come from how host entries are matched. Listing `example.com` opens only that exact name. Listing `*.example.com` opens all of its subdomains without opening the parent. A sandbox that needs both kinds of host needs two entries, `example.com` and `*.example.com`, in the environment's `allowed_hosts` list.